**Debugging a weird run. Quickest way to dump the type and ID of each event in a Claude Managed Agents session, using Ruby?**

Poll the event list and let the SDK walk the pages:

```ruby
client.beta.sessions.events.list(session.id).auto_paging_each do |event|
  puts "#{event.type}: #{event.id}"
end
```

`client.beta.sessions.events.list` takes the session ID, and `auto_paging_each` deals with pagination, handing events to your block one at a time. You don't fetch follow-up pages yourself. Should you want to filter the dump, note that `event.type` is a Symbol in the Ruby SDK, so compare with `:"agent.message"` and not the String `"agent.message"`. For following events live, the beta namespace has a separate method, `client.beta.sessions.events.stream_events(session.id)`.